The grower at a tomato greenhouse pressed the emergency stop in her irrigation app, yet the valves stayed open for another ten minutes.

The button sends a `user.interrupt` to a Claude Managed Agents session with async tools, the mode in which the agent keeps working while tool calls run. The interrupt ends every script on the threads it reaches, including scripts that a refusal or an error left open. The server closes those scripts' open calls and writes an error result for each.

The valve routine, however, is a custom tool running in the app's own code, and an interrupt doesn't stop that code. Have the routine check whether its call already has a result before each step that can't be undone, and have the button halt the routine directly too. One more thing can survive: a process that a `bash` call left in the background in a cloud environment can outlive the interrupt.